**Office and network prerequisites for the Claude add-in on Claude for Government?**

Check three things before deploying Claude for Microsoft 365, which is in early access in Claude for Government. First, Office must be one of the builds listed under supported versions for Excel, Word, and PowerPoint. Second, Office on every device must be able to reach your Claude for Government host over HTTPS on port 443. Third, because the add-in is deployed through the Microsoft 365 admin center, users need the Microsoft 365 Apps versions and Exchange Online mailboxes listed in Microsoft's requirements for Centralized Deployment. Other hosts must also be reachable, including Microsoft's `office.js` library host and, from browsers, the sign-in hosts.